Priya runs platform engineering at a company with several teams, each in its own Anthropic workspace. She wants a single address where event notifications arrive, one that belongs to the whole company and isn't attached to any one team's workspace, and she wants it defined in code like the rest of her infrastructure.

The Anthropic Terraform provider (`anthropics/anthropic`, currently in public beta) has a resource for this: `anthropic_beta_organization_webhook`. It defines a webhook endpoint owned by the organization instead of by a workspace. The endpoint is an HTTPS URL, and each event it subscribes to produces a signed request sent there. Priya declares it with a URL and her event types:

```terraform
resource "anthropic_beta_organization_webhook" "company" {
  enabled_events = ["user_profile.enforcement_action_opened"]
  url            = "https://example.com/anthropic-webhooks"
}
```